A `ConfigChange` command hook registered without a `matcher` lets Claude Code run an audit script for configuration file changes from any source during a session. This entry calls `audit-config-change.sh` to log changes for security auditing:

```json
{
  "hooks": {
    "ConfigChange": [
      {
        "hooks": [
          {
            "type": "command",
            "command": "${CLAUDE_PROJECT_DIR}/.claude/hooks/audit-config-change.sh",
            "args": []
          }
        ]
      }
    ]
  }
}
```

The log has gaps. Changes that take effect without `ConfigChange` hooks never reach the script, including server-managed settings updates and rules saved with `/permissions` in the same session.